Getting an MCP server, plugin, app, or Skill folder listed in an Anthropic directory does not end the developer's work on quality and security. Standards must stay consistent with Anthropic's Software Directory Policy, which may be updated from time to time, and software that falls short may be taken out of some or all of the directories. Developers agree to this continuing obligation, and acknowledge the risk of removal, in the Anthropic Software Directory Terms.